**I've been trimming the reference material in my Agent Skill because I assumed every bundled file counts against Claude's context. Is the trimming needed?**

Not for files that sit unread. Reference files, data and documentation bundled in a Skill consume no context tokens until Claude actually reads them. You can include complete API docs, extensive examples and large datasets with no context penalty before they're accessed.

The cost arrives at read time, when an opened file does take up tokens. Conciseness still matters in `SKILL.md`, the Skill's main instruction file, since every token in it competes with conversation history once it's loaded. Keep the comprehensive material in separate files that Claude opens as needed.